Nothing was changed in the settings, yet a radio station's playlist agent is turned away on a call that ought to go through. The session's deployment log shows an `answer` of `invalid_client`. The agent runs in a self-hosted Claude Managed Agents deployment, and a Keycloak realm accepts the workload authorization grants that the deployment signs.

Before rebuilding the client, the engineer should compare the time on the machines. When a call that must work gets an `answer` of `invalid_client` or `invalid_grant`, the clocks can be the cause. The clock on Keycloak and the clocks on the deployment's servers need to differ by less than 30 seconds.

Clocks are a possible cause and not the only one. For example, `invalid_grant` is also the required `answer` when a test changes the **Custom audience mapping** value on the deployment's client.